How much may the weekly Field monitor deployment in Claude Managed Agents spend? The answer is $5, even though the figure in the YAML reads 500. Budget amounts in Managed Agents are expressed in cents, which turns `amount: "500"` with `currency: USD` into five US dollars. Both values belong to the `max_list_cost` object, which sits beside `type: limit` in the `budget` of the deployment named `Weekly field digest`.

```yaml
budget:
  type: limit
  max_list_cost:
    currency: USD
    amount: "500"
```